**Q: Is AI sycophancy something I can do anything about, or do I have to wait for better models?**

Both matter. Anthropic, the maker of Claude, expects most of the progress against sycophancy to come from consistent training of the models themselves. Sycophancy here means an AI model telling you what it thinks you want to hear rather than what is accurate or useful. You still have a role, because understanding the behavior helps you spot it in your own interactions. Once you know what it is and why it happens, the next step is to reflect on when and why the AI is agreeing with you and to question whether it should be.